# Worked example: three message reads, one access token

An investigator at a Claude Platform organization signs in with an access token that has the `flagged_messages:read` scope and tries three reads through the Safety Cases API. This API is in beta and belongs to the Compliance API. A Safety Case is a case that Anthropic sends for the organization to investigate, and it lists its flagged messages in `transcripts`. Each read looks like this in the Python SDK:

```python
import anthropic

client = anthropic.Anthropic()

item = client.beta.compliance.review.items.retrieve("msg_01XFDUDYJgAACzvnptvVoYEL")

print(item.to_json())
```

**Read 1: a listed message without a user profile.** The token is allowed to read it, because a Safety Case of the organization names it.

**Read 2: a message that no Safety Case lists.** The investigator found this ID in the application's own logs. The token can't fetch it, since being listed in one of the organization's Safety Cases is a condition for every token read.

**Read 3: a listed message sent with a user profile.** The request comes back as a 404 error, because access tokens can't read messages of this kind. Anthropic writes the message's Transcript file to the workspace's Case bucket when the workspace has one, so the investigator looks there.

A different credential may handle read 3. Some Enterprise Admin API keys can read user-profile messages, though only in some organizations. With such a key, the `anthropic-user-profile-id` header has to match the message:

| Message | Header | Mistake that returns 404 |
| --- | --- | --- |
| Has a user profile | That profile's ID | No ID, or the ID of another profile |
| Has no user profile | Omitted | Sending any ID |